**Q: I keep hearing there's an Anthropic thing that writes status updates for product managers. What is it called and how do I run it?**

It is the stakeholder-update skill, one part of Anthropic's Product Management plugin in the GitHub repository anthropics/knowledge-work-plugins. The plugin is designed primarily for Cowork, Anthropic's agentic desktop application, and also works in Claude Code. The skill generates a stakeholder update shaped by two things: who will read it, and the cadence on which it goes out. You call it as a slash command and follow it with the update type and the audience:

```
/stakeholder-update $ARGUMENTS
```

The argument hint for `$ARGUMENTS` is `<update type and audience>`, so a weekly update for executives is the kind of thing you would name there.